The `runs` command of `cma-server sched` lists the open workflow runs on a self-hosted Claude Managed Agents server, giving you the session ID and run ID of each. Workflow runs are background executions of agent-written scripts under dynamic workflows (beta). On Kubernetes, run:

```bash
kubectl -n cma-server exec deployment/cma-server -- /usr/local/bin/cma-server sched -config /etc/cma-server/config.yaml runs
```

When the server values file sets `earlierNames: true`, substitute the earlier object names in this command.